**Iteration cases jumped a lot, the test set barely moved. Did we win?**

*Five rounds of `/claude-api hillclimb` on our Claude-powered support bot. The cases we studied look great now, so I'd like to call it a success.*

Judge it by the test set. In eval hill-climbing (running a fixed eval, reading failures, changing the app and rerunning), the result is the test-set delta versus the starting point. If that delta is small, the improvement is small. Gains on the cases you read while iterating are the process that got you there, because your edits were shaped by those exact cases. Tuning on the same cases that you score on is a way to fool yourself, and your gap between the two numbers is why the workflow counts only the test-set figure.